**Which credential for setting a plugin's installation setting via the Claude Plugins API?**

An Admin API key that has the `write:plugins` scope. That is the accepted credential for Set Plugin Installation Setting, `POST /v1/organizations/plugins/{plugin_id}/installation_settings/{target}`, which writes an organization-owned Plugin's installation setting for the organization or one RBAC Group. The key can be passed in the authorization header like this:

```bash
-H "Authorization: Bearer $ANTHROPIC_API_KEY"
```

Here `$ANTHROPIC_API_KEY` has to hold the Admin API key with `write:plugins`. The Plugins API is limited to Claude Enterprise organizations; Claude Platform (Claude Console) organizations and organizations with HIPAA readiness enabled cannot use it.